Which output stream holds the details of a failed Claude API request made with Anthropic's `ant` CLI? The method, the URL and the status are on stderr. The error message is on stdout or stderr depending on the release, which matters to a script that captures only one of the two. Older releases put the message on stdout, while it joins the other details on stderr starting with `ant` 2.17.0.